A heating and cooling business has an order that totals USD 888, and its distributor will not ship anything under USD 1,000. The owner wants to know what closing that gap would really cost her.

When an order still falls short of a vendor minimum and the vendor will not ship, the inventory-planner skill in Anthropic's small-business plugin treats it as a real decision for the owner. Claude is told to show three numbers every time: excess units, excess dollars and excess days of stock. In the skill's sample, clearing the minimum means one more case: "40 filters, USD 148, about 10 extra days of stock at the 4.1/day rate."

The owner then decides. The instruction on padding is firm: "Never silently round an order up to a vendor minimum."